**Keeping raw rows out of the context window**

Per-region revenue queries can return large result sets, and handling them region by region through the model takes a round trip for each one. Claude Opus 5.6 can instead write code that iterates over the regions, sums the rows programmatically and returns only the conclusion. Token use drops because the aggregate replaces the raw data, and the model round trips fall from N to 1. On the Claude API, this approach is the batch processing with loops pattern of programmatic tool calling, which depends on code execution tool version `code_execution_20260120` or later.